**I've found separate upgrade guides for Claude Opus 5.6, Claude Sonnet 5.6 and Claude Haiku 5.5 in Anthropic's docs, so I assumed every model gets its own. I can't find a standalone one for Claude Mythos 5.2, though. Is it missing?**

It isn't missing; it is shared. In the Claude Platform documentation, Claude Mythos 5.2 is paired with Claude Fable 5.2 in one combined document, titled "Claude Fable 5.2 and Claude Mythos 5.2 migration guide." Use that guide whichever of the two models you are moving to from a previous Claude version.

The one-guide-per-model pattern that you noticed holds for the other three. Claude Opus 5.6, Claude Sonnet 5.6 and Claude Haiku 5.5 each have a dedicated migration guide.